A newly hired product manager hears that the pricing decision was discussed in a private channel in Teams. She asks Claude to find it, and nothing from that channel comes back, although a teammate's identical question worked.

The difference is membership. Claude's Microsoft 365 connector mirrors each user's Microsoft 365 permissions. If a person can see a private Teams channel, Claude can search it for them; if they aren't a member, Claude can't. Her teammate belongs to the channel and she doesn't.

The fix happens in Teams, not in Claude: she needs to become a member of the channel, and then she can ask again, for example, "What did the pricing channel decide about annual plans?" Claude can't change Teams settings or permissions, so it can't add her. Teams access also requires a work or school account, since personal Microsoft accounts don't include Teams.